# Analysis-only pass or full rebalance prep: how the drift-analysis template differs

Anthropic's Claude for Financial Advisors plugin supplies workflows for Claude Cowork. Its `portfolio-rebalance-review` skill writes up a household's portfolio using the template `skills/portfolio-rebalance-review/templates/drift-analysis.md`. The template serves two scopes. An analysis-only pass, run at the advisor's request, describes the portfolio without proposing changes. A full rebalance prep adds a draft rebalance plan, a model mapping and a rationale memo.

| Part of the document | Analysis-only pass | Full rebalance prep |
|---|---|---|
| Draft Rebalance Plan | Omitted | Included |
| Before / After | Omitted | Included, directly after the draft plan |
| Footer's scope line | "Analysis only, per advisor request — model mapping, the draft rebalance plan and the rationale memo were not run this pass." | "The model mapping and the rationale memo follow." |

On a full prep, Draft Rebalance Plan carries the plan table and totals from Step 4 of the skill. It also has a line labelled "Tax-advantaged accounts first", which takes one of two values: "yes" or "the household has none".

Before / After then sets the target, the present allocation and the result of the draft side by side:

```markdown
| Asset Class | Target % | Current % | After Draft Plan % |
|---|---|---|---|
| | | | |
```

Two parts of the footer stay the same under either scope. The document is marked "For internal use", and it tells the reader to run client-facing excerpts through `/compliance` before sharing them.